Once the stress test is signed off, a team following the Claude Code Migration Kit reaches Step 3, where the actual translation of code into the new language begins. The kit, which lives at anthropics/code-migration-kit-with-claude-code on GitHub, supplies a dedicated prompt for starting that step. Titled "04 — Translation kickoff", it is stored in the repository as `prompts/04-translation-kickoff.md`.